A front-end developer habitually adds every tool as a project dependency, and he plans to do the same with his sandboxing tool while letting the agent write to the project folder. For Anthropic Sandbox Runtime (srt), that placement is unsafe. A copy in `<project>/node_modules/` with the project writable can be rewritten by a sandboxed command, and the next `srt` run there executes the rewritten result unsandboxed. The package belongs outside every allowed write path. He has two ways to do this: install it in a global prefix that lies outside those paths, or use `npx` run from outside the project. A copy compiled into an application is unaffected by the problem.

```bash
npm install -g @anthropic-ai/sandbox-runtime
```

He confirms that his global prefix is not under an allowed write path.